**If a Claude model supports fast mode, can I assume it does so wherever I deploy it? I'd like a single allowlist in our config.**

A list keyed only on model name will be wrong somewhere. Fast mode, the premium-priced option for higher output tokens per second, covers select models, and three things decide its status: the model, the platform and the API. The status is either available or research preview.

Claude Opus 5.6 shows the platform effect: it has fast mode on both Google Cloud platforms, but it is not listed for the Claude API. Claude Fable 5.2 shows the API effect: on the Claude API it has fast mode through the Messages API, but not through Managed Agents. Claude Opus 5 has fast mode in research preview only. Key your allowlist on model, platform and API together.